Devon has owned a two-truck landscaping company for nine years and has set aside one rainy week to learn how Claude could help with the office side. He wants to be told what to open first, not handed a long catalog.

Claude Academy's collection "Claude for small business" answers that with three resources under the heading "Start here":

1. "AI Fluency for small businesses" builds practical AI collaboration skills for owners and staff.
2. "How to install and use the Claude for Small Business plugin" takes him from installation to a finished first task.
3. "Using Claude for your small business" walks through three workflows from that plugin and shows what Claude does at each step.

Devon finds all three at https://academy.claude.com/collections/small-business. Together they give him general skills, a plugin tailored to his company, and worked examples of it in use.